**Standard vs. Priority Tier on the Claude API: what's the practical difference?**

It comes down to how requests are prioritized. Standard is the default tier for all API requests. The API prioritizes a Standard request alongside all other requests, and availability is best-effort.

A Priority Tier request is prioritized over all other requests. That helps minimize "server overloaded" errors, even during peak times. Note the word "minimize": the prioritization helps reduce those errors and is not a promise of zero.

Access differs too. Priority Tier requires an existing capacity commitment, and Anthropic has stopped selling those. Holders can use it through their contract end date. Service tiers overall are legacy.